`GET /v1/compliance/organizations/{organization_id}/security_posture` is an endpoint of the Claude Compliance API. It gets an organization's security controls together with their current results. The organization is identified by the `organization_id` segment of the path, and the method is `GET`:

```
GET /v1/compliance/organizations/{organization_id}/security_posture
```

The operation is documented under the title "Get an organization's security posture", and it answers with a `SecurityPostureRetrieveResponse` object.